Suppose a teammate wants to edit the KMS key's policy or adjust an IAM role after your Amazon S3 bucket and its roles have been created for Enterprise Frontier Safeguards (beta) customer-owned storage. Don't make that edit, and don't alter the bucket or its bucket policy either, because Anthropic's checks fail when they find such a change. Exactly one change is permitted at that stage, which is to set `ReviewExpiryDays`.